An inventory app for a chain of bookshops has a stock-count job that takes minutes. Its developer wants Claude to have a way to pause when there is nothing left to do until the count comes back.

Async tools on the Claude Messages API provide a wait tool for this. Claude calls it when it has nothing else to do or say until a result arrives. In Python it goes in `tools` beside the ordinary custom tools:

```python
tools = [
    {
        "name": "count_stock",
        "description": "Count the stock of one shop. A count takes minutes.",
        "input_schema": {"type": "object", "properties": {"shop": {"type": "string"}}, "required": ["shop"]},
    },
    {"type": "wait_20261101", "name": "wait", "max_wait_seconds": 600},
]
```

`max_wait_seconds` is the longest single wait. The API tells Claude this value but measures no timeout, so the app's own code has to end a wait after 600 seconds and answer the call.